`userPluginMarketplacesEnabled` changed in a breaking way for third-party (3P) deployments in Claude Desktop v6.28899.2 (2026-11-19). With the key off, plugins kept in skills folders usually no longer loaded, which stopped their hooks and servers. The `/plugin-authoring` command was turned off as well. Plain skills continued to load. A notice appeared in just one case: a local session that had such a folder and no launcher.